To keep one run's Canva Doc from colliding with another's, each doc receives a title built from the page title, business name and date. The naming happens in a transaction: `read-design` opens it, `edit-design` applies one `update_title` operation, and the skill commits. Every delivery is a fresh design, and existing designs are left unedited. These rules come from the `canva` output preference in Anthropic's small-business plugin, described in its `artifact-style.md` guide.